**Q: The thinking summary is way too wordy for my little mobile status bar. Anything more compact, and does it only work on the newest models?**

Try thinking titles, which Anthropic launched in beta on December 21, 2026. They are short status lines that show your users what Claude is working on while it thinks. They aren't limited to the newest releases: the beta covers Claude 4 and later models. Three things are needed to get them from the Claude API. Make a streaming request, send the `thinking-display-titles-2026-12-01` beta header, and set `thinking.display` to `"titles"`. The titles come in place of the thinking summary, so a request configured this way returns titles rather than both.